A help desk technician, Sofia, gets a ticket from a data engineer. He signed in to the company organization from Claude Code, yet none of the central settings show up in his terminal or in VS Code. His laptop has an old `managed-settings.json` that holds nothing but a proxy variable.

That one line explains the symptom. In a Claude Desktop third-party (3P) organization that manages Claude Code from the Enterprise Admin Console, a computer with Claude Code managed settings makes Claude Code in the terminal and in VS Code ignore the console completely. Even a single setting counts. Managed settings can also be an MDM profile on macOS or a registry policy on Windows outside `HKCU`.

The exception is managed settings that name the organization. Sofia's team can add that and keep the file, or move the settings into the console and remove all of them from the laptop.